From the command line, a developer at a board-game rulebook editor registers each vetted publisher, then comes back later to flag it as eligible. Twice the second step was forgotten, and she wants one command that does both.

Claude Platform lets a user profile create request mark the profile too. Two additions are required:

- the `platform-efs-attestation-2026-11-05` beta
- `policy_attestations`, the same content used when marking an eligible end customer (`policyAttestations` in Java and PHP, `PolicyAttestations` in C# and Go)

In the CLI, as in the SDK, she calls the beta create method and passes the beta. The additions are identical whether the publisher is getting Enterprise Frontier Safeguards (EFS) or zero data retention (ZDR), so one command serves both. Customers who aren't eligible, or who get neither program, still need a profile created without the mark.